**Q: Replaying Claude Managed Agents history after a reconnect hands me old tool calls again. Do I execute all of them, none of them, or what?**

Only the outstanding ones. For each call in the history returned by `events.list()`, ask two questions. Does the history already contain a result for it? Does your own record show that you started it? If either answer is yes, don't start the call. Answer all the rest.

The second check matters because a call that you began before the connection dropped may have no result in the history yet, so your client needs its own record of the calls it has started. Async tools have separate reconnection guidance, so check it if your session uses them.